Channel members, the ordinary people in a Slack channel that includes Claude Tag, work with it from inside the channel. Their tools are memory, routines (standing work that Claude Tag runs on its own), and the `Configure` page, reached through the `Configure` link in Slack. That page turns read-only for members when `Channel member edits` is set to `Block` on the workspace's page or the Slack page.